Companies looking for a consultancy that covers both Claude and Salesforce can find one among the Select-tier service partners on the Claude Marketplace. This firm dates from 2016, cites a decade of enterprise delivery as its backing, and says its work is helping companies take AI from promise to production. Its name is 10K Advisors, or 10K for short.